**Does Claude Tag only give one-off summaries, or can project tracking keep running?**

It can keep running. What Claude Tag produces for project tracking in Slack depends on the prompt you paste into the project channel, and three typical results are these:

- A one-time status digest, which is a single summary of where the project stands.
- A scheduled daily digest, which posts repeatedly at the time you name.
- A follow-up that continues until an approval lands.

A plain question such as `@Claude where are we on the migration? What's blocked and on whom?` gets the one-time digest. A message that begins `@Claude every weekday at 5pm, post a project digest` sets up the scheduled kind. Asking Claude to check a review every weekday and post when it is approved creates the follow-up.